**A successful revoke response doesn't prove the customer is unlinked**

Imagine that a mistyped connection ID goes to the revoke endpoint, `https://auth.claude.com/v1/oauth/revoke`. No connection matches, so nothing ends. A retry against a connection that ended earlier looks identical: in both cases, `revoked_connection_ids` comes back with no entries. Since the list alone can't separate the two, look up whether the customer is linked. Call `GET /v1/user_profiles/{id}` with `oauth_app_id` and the `user-profiles-search-2026-08-30` beta header, where `disconnected` means that the connections have ended. These calls serve Linked billing in the Claude Platform OAuth beta.